**Replacing a manual step with a few lines of Python**

At a home-router support company, the last step of the review runbook reads "tell Anthropic what we found." A developer wants it scripted after reviewers confirmed that flagged messages showed cyber misuse.

The Safety Cases API, in beta within the Compliance API, answers a Safety Case (Anthropic's notice of flagged messages) in one call. On Claude Platform, put a Console Admin API key in `ANTHROPIC_ADMIN_KEY`; it must have been created while this API was available to the organization. The Python SDK takes the Safety Case ID as the first positional argument:

```python
client = anthropic.Anthropic(api_key=os.environ["ANTHROPIC_ADMIN_KEY"])

case = client.beta.compliance.review.cases.respond(
    "rvc_01Hq3Zt8KpWv5NcR2yLbXs7D",
    determination="violation",
    policy_categories=["cyber"],
)

print(case.status.type)
```

A 200 result is the closed Safety Case with `status.reason.type` set to `responded`, confirming that Anthropic received it. The answer can't be changed later.